**Q: My Claude Managed Agents agent can load webpages, though I never enabled that. Why, and what can I restrict?**

Web fetch, the tool that retrieves webpages and PDFs, is part of the agent toolset in Managed Agents. It is on by default once the toolset is added.

Two kinds of settings go on the toolset's `web_fetch` entry: domain lists, which can't include paths, and `max_content_tokens`, which guards against fetching content large enough to consume excessive tokens. Three settings are not available in Managed Agents: `max_uses`, `citations` and `cache_control`.

The Messages API works differently. There you add a `web_fetch` tool to the request's `tools` yourself, and that tool definition does accept `max_uses` and `citations`.